# Decision guide: `/verify`, `/code-review ultra` or `/steward` in Claude Code

Three Claude Code commands help late in the life of a change, and each answers a different question. `/verify` and `/steward` are skills bundled with Claude Code and are typed like any other command.

**Does the change behave correctly when the app runs?** Use `/verify`. It builds your project's app, runs it and observes the result, so the confirmation doesn't rest on tests or type checks.

**Does the code need a deep review?** Use `/code-review ultra`, which is the preferred invocation; `/ultrareview [PR or branch]` is an alias. Multiple agents review the code in a cloud sandbox. The argument decides the target:

- A PR reference reviews that pull request.
- A base branch or commit changes the comparison base.

Pro, Max and Ultra plans include 3 free runs. Usage credits are required after those.

**Is a pull request already open and collecting feedback?** Use `/steward [pr] [+bot]`, or its alias `/ship:steward`. Within the current session, it watches your open pull request on GitHub, GitLab, Bitbucket or Azure DevOps and pushes fixes for review feedback and failing checks. `/steward stop` ends the watch.

**`/steward` or `/ship`?** Both watch a pull request and push fixes. `/ship` reviews the change first, and `/steward` skips that review, so pick `/steward` when you want only the watch.

| Need | Command |
|---|---|
| Evidence from the running app | `/verify` |
| Multi-agent review in the cloud | `/code-review ultra` |
| Fixes pushed to an open pull request | `/steward` |